A language-tutoring app holds long chats with students. To stay within its input budget, the developer summarizes the whole conversation now and then. Afterward the tutor can't quote the sentence the student wrote a minute ago, because only a paraphrase survives.

Keep-tail compaction on Claude Platform fits this case. On-demand compaction is a Claude API request that returns a summary of the messages sent to it. The keep-tail variant summarizes only the older turns and sends the most recent turns after the summary, word for word.

The developer picks a cut point in the history, sends the earlier messages with `"compaction": {"type": "summarize"}`, and then sends the returned compaction block followed by the recent turns. The student's latest sentences reach Claude verbatim. The feature is in beta, uses the header `compact-2026-09-04`, and supports select models such as Claude Opus 5.6.